**Profile and federation lookup order in Claude Code**

The lookup for Anthropic profiles and federation credentials in Claude Code covers three sources and ends at the first one that is set:

1. A named profile, chosen with `ANTHROPIC_PROFILE`.
2. Federation variables: `ANTHROPIC_FEDERATION_RULE_ID` and `ANTHROPIC_ORGANIZATION_ID`, both set.
3. The active profile, from the `active_config` file in the Anthropic configuration directory or a profile named `default`.

A Claude Console API key saved by `/login` ranks above all three, and `/logout` removes it. The lookup is skipped in bare mode, Claude Desktop and cloud sessions.